# Why a tool_use block is not always permission to run a tool

In the Claude API, a `tool_use` content block is the model's request to call a tool with a given input. The TypeScript SDK's tool runner, `client.beta.messages.toolRunner`, acts on such blocks automatically. When the runner streams, the application sees each finished message before its tools execute, and three situations call for intervention at that point.

The first is truncation. A turn can end on `max_tokens` while an input is still being written, and the partial input may nevertheless satisfy the tool's Zod schema. The rule is stated in terms of `stop_reason`: a turn that holds a tool call and ended with anything other than `tool_use` or `pause_turn` must not reach execution.

The second is refusal. A turn whose `stop_reason` is `refusal` may contain a `tool_use` block that was cut off mid-input. The loop breaks, and that turn's tools are never run.

The third is subtler, because the stop reason looks ordinary. Following a fallback, a message that ended with `end_turn` can still contain the call made by the model that refused. A `tool_use` block paired with `end_turn` is therefore a signal to break.

```typescript
class TruncatedToolInput extends Error {}

for await (const messageStream of runner) {
  for await (const event of messageStream) {
    // handle stream events
  }
  const message = await messageStream.finalMessage();
  const hasToolUse = message.content.some((b) => b.type === "tool_use");

  if (message.stop_reason === "refusal") break;
  if (hasToolUse && message.stop_reason === "end_turn") break;
  if (hasToolUse && message.stop_reason !== "tool_use" && message.stop_reason !== "pause_turn") {
    throw new TruncatedToolInput(`tool input cut off by ${message.stop_reason}`);
  }
}
```

Order matters in this code. The two `break` statements come first, so refusals and leftover calls end the loop quietly, while remaining cases such as `max_tokens` raise `TruncatedToolInput`, an error that retry code rethrows. The check is essential on `@anthropic-ai/sdk` releases before 0.121.0, which run such a turn's tools anyway.